The Flourish MCP Server, which connects Flourish client data with Claude for financial advisors, uses permission-based access. Its Claude marketplace listing, Flourish Financial, states the point this way: "Permission-based access ensures that client information is protected while giving firms the power of AI-driven discovery." The listing presents permissions as the means of protecting client information while advisors explore that data in Claude.